Too much data for the space in a pitch deck template can be handled by keeping the points that are most relevant or recent, or by aggregating and summarizing where that is appropriate. Footnotes can point to the additional data that was left off the slide, and critical data justifies recommending a larger template. The Pitch Agent plugin's pitch-deck skill offers these options in its content mapping reference, in Anthropic's anthropics/financial-services GitHub repository.